`gcql-advanced` is one of the components included in the groundcover plugin for Claude, listed in the plugin marketplace on claude.com. It composes non-simple gcQL, that is, the more involved queries for groundcover's read-only public query tools. The uses listed for it include multi-pipe queries, grouped aggregations, multiple aggregations, math, joins or subqueries, and post-aggregation filters. It sits in the plugin alongside the `discovery` component and the groundcover connector.